**Serving both UI-capable and text-only hosts from one tool**

Not every MCP host renders UI, so a tool with an MCP App attached has two audiences. Text-only hosts need a readable line describing the outcome, while the interactive view needs data it can turn into visuals. In the dice example from Claude's MCP Apps quickstart, that data is `{ sides, count, rolls, total }`, from which the view draws each die. The tool result carries the two side by side: the text remains in `content`, and the object for the UI goes in `structuredContent`.